**A teammate says all the `server-side-fallback` beta headers are interchangeable. `"default"` gives me a 400 on `server-side-fallback-2026-06-01`, so I doubt it.**

You're right. Both dated betas accept lists, but `server-side-fallback-2026-06-01` rejects `"default"`. It also returns a 400 error for unsupported `thinking`, effort, or task budget, so you set the whole field on the entry; `server-side-fallback-2026-07-01` drops to the model's default. On June's beta an entry's `output_config` replaces the entire object, and `null` counts as not set. July's merges field by field, and `null` unsets the value (except `max_tokens`).

They agree on two points. An unsupported `speed: "fast"` from the request runs at standard speed, and both are fallback credit betas, so refusals carry the token fields. With any other `server-side-fallback` beta, `fallbacks` gets a 400 error.